"I'm in the group, and I still can't see it," says a developer at a company that builds restaurant booking software. His manager set up a custom role with **Can manage** in the **Security posture** row, assigned it to the developer's group, and expected the Security posture page in claude.ai to open for him.

The thing to check is the developer's role type on the Members page. A custom role gives access to the Security posture page only to a member whose role type there is **Custom**. For a member with another role type, such as **User** or **Admin**, custom roles give no access to the page at all.

Here the developer is listed as **Admin**, so the group's custom role does nothing for him on this page. His role type needs to be **Custom** before the **Can manage** setting lets him see the page and attest.